**Cyber Verification Program requests with Claude Opus 5.6**

Requests made under the Cyber Verification Program may fall outside an organization's eligibility to use Claude Opus 5.6 under legacy zero data retention (Legacy ZDR). The program sets rules of its own for Legacy ZDR, and those rules are what to consult for such requests. An account team's confirmation, or an approved Verification Portal application, should not be assumed to settle the matter for program traffic.